# `has nothing to read, so it could wait forever`, about `cat`

Claude Code shows `has nothing to read, so it could wait forever` about a `cat` command that has no input. The message warns that such a command might never finish. Either of two requests fixes it: ask Claude to remove the `cat` command, or ask Claude to give the command input to read.